**Finding which agent handled a Managed Agents turn**

To learn which agent and model did the work in a Managed Agents turn, read the OpenTelemetry span whose `gen_ai.operation.name` equals `invoke_agent`. On it, the agent's ID sits in `gen_ai.agent.id`, its name in `gen_ai.agent.name`, and its model in `gen_ai.request.model`. A value for `gen_ai.agent.description` shows up only when the agent was given a description. These values refer to the agent running that turn's thread; on an advisor thread the ID and description are left off. The span carrying them is `anthropic.session.turn`, and the Claude API emits it.